Consider a Claude Platform workspace that allows both `"us"` and `"global"` inference and falls back to `"us"`. A Messages API call with no `inference_geo` parameter runs on US-based infrastructure, while a call specifying `"global"` overrides the fallback, since that geo is allowed too. The fallback could not be a geo missing from the workspace's allowed list. It is stored in the `default_inference_geo` setting, which is read-only and set to `"global"` on Claude Models on Google Cloud (Anthropic managed).